A wholesale florist's engineer has stopped one of the clusters that linked Claude to the order system. Looking through the old secrets, he notices that another cluster was set up with the same connect token, and he hesitates before asking for a cleanup.

Token cleanup for a removed install of a Claude Enterprise MCP tunnel goes through an Owner (Owner or Primary Owner). The Owner finds the tokens by name on the tunnel's page and revokes two kinds: the install's own connect token and any setup token that it got.

The shared token is the exception. When another install shares the connect token, keep it for now. Finish the last removal step, which deletes the departing install's credentials, and only then replace the connect token on the install that stays. Giving each install its own connect token avoids this, because revoking one keeps the others connected.